**A session stopped with `budget_reached` in the middle of a turn I don't trust. It's effectively dead now, isn't it? This is self-hosted Claude Managed Agents.**

It's only held. A session at its budget can continue its turn as soon as someone raises the budget or removes it, so a colleague adjusting limits later could set that turn going again.

If the turn must never continue, archive the session. You don't need to pause the agent again to do that. Archiving can't be undone, however, and the session can lose `/workspace`, so copy the session's files first and archive afterward. Check that the copy printed no error and that `tar -tf` lists the files that you expect.